# On-call runbook: `401` responses from an agent sandbox after a token refresh

**Scope.** Agents that call the Claude API from a sandbox with a Linked billing customer's OAuth access token (Claude Platform OAuth, beta), read from a credentials file.

**Background.** Your back end refreshes the token and sends the new one into the sandbox over a channel that your team built. Code in the sandbox, running as the agent's user, writes it to the credentials file. Within a few minutes of a refresh, a request with the earlier token gets a `401`.

## Step 1: Match the `401` to a refresh
A `401` that follows a refresh by a few minutes is expected behavior. The client can read the file again and send the request with the new token.

## Step 2: Check the SDK language
With the Anthropic TypeScript or C# SDK on its own, that one request fails. Send it once more, and the next request uses the new token. If the alert comes from one of these SDKs, confirm that the calling code resends.

## Step 3: Confirm delivery
Rereading helps only if the file has changed. Check that the back end sent the new token, that your channel carried it, and that the code in the sandbox wrote it.

## Step 4: Check the time left at write
Compare the write time with the file's `expires_at`. A token needs more than 30 seconds left when it is written. The SDK also rereads the file in the last 2 minutes before `expires_at`, or in the last 30 seconds in Java.

**Don't loop on refreshes at the back end.** A late retry of a refresh ends the customer's link.